**Undoing "I already knew that"**

During a rushed week, Marcus told Claude Code that he already knew several topics its "Heads up" notes raised. He now wants to wipe those answers and start fresh.

The notes belong to the "You should know" mod, a built-in plugin that is off by default and requires Claude Code v2.1.287 or later. Claude Code stores recent notes and the topics marked as known in a file under `~/.claude/plugins/store/` whose name starts with `cc-plugin-you-should-know`.

Claude Code deletes the file on its own once no session has read or written it for the number of days in the `cleanupPeriodDays` setting. To clear the notes and topics sooner, Marcus can delete the file himself, but only while no session is running. He exits every Claude Code session first and then removes it.